**Minimum font size on k12-lesson-plan-creation handouts?**

Body text must be at least 12 point. That rule comes from `claude-artifact.md`, the guide in Anthropic's `k12-lesson-plan-creation` skill that tells Claude how to lay out printable pages on a Design canvas, where a teacher edits pages in place and exports them as a PDF. The guide adds a second size rule: a label on a writing space is the same size as the question it answers. Twelve point is a floor for body text, and the same guide asks for big, friendly type for young readers.